`isolation` is an optional frontmatter field for Claude Code subagents. Setting it to `worktree` runs the subagent in a temporary git worktree. By default that worktree branches from your repository's default branch, not from the parent session's `HEAD`. If the subagent leaves the worktree unchanged, Claude Code can remove it.

```yaml
---
name: repo-auditor
description: Audits a large repository and reports what it finds
isolation: worktree
---
```